An `aws *` pattern in Claude Code's `sandbox.excludedCommands` list, which names commands that can run outside the Bash sandbox, does not release every `aws` command. One that includes `--profile`, or that starts with an `AWS_PROFILE=` prefix, stays sandboxed under that pattern. For those commands, use `filesystem.allowRead` and `filesystem.allowWrite` entries instead. Such entries apply to any sandboxed command, not only to `aws`.